**Q: How do I phrase instructions, output formats and examples inside a skill?**

The skill-creator skill in Anthropic's `anthropics/claude-plugins-official` repository offers three writing patterns. First, prefer the imperative form in instructions. Second, an output format can be defined with an explicit template:

```markdown
## Report structure
ALWAYS use this exact template:
# [Title]
## Executive summary
## Key findings
## Recommendations
```

Third, it is useful to include examples, which can be formatted as Input/Output pairs:

```markdown
## Commit message format
**Example 1:**
Input: Added user authentication with JWT tokens
Output: feat(auth): implement JWT-based authentication
```

The skill-creator adds one caveat: if the examples themselves contain "Input" and "Output", you might want to deviate a little from that format.